"Always allow" is a per-server button in the Claude for Microsoft 365 add-in, labeled with the server's name, as in "Always allow FactSet tools". Selecting it stops the add-in from asking before calls, and the choice covers all tools on that MCP server. Otherwise the add-in asks the member before each call. A server from the Enterprise Admin Console reaches the add-in only without tool rules, so the member's approval is the add-in's only check on a tool.